`max_jwt_lifetime_seconds` on the Anthropic federation issuer must be `86400` for Azure managed identity workloads that use Workload Identity Federation with the Claude API. Their Microsoft Entra tokens carry up to 24 hours between `iat` and `exp`. Neither the `7500` set by the Claude Console's **Connect workload** wizard nor the issuer's 1-hour default is long enough, so the exchange fails.

```json
{
  "name": "azure-prod-tenant",
  "issuer_url": "https://login.microsoftonline.com/<TENANT_ID>/v2.0",
  "jwks": { "type": "discovery" },
  "max_jwt_lifetime_seconds": 86400
}
```

Accepting a longer lifetime also keeps a leaked Entra token exchangeable for longer.